Verification of an Enterprise Frontier Safeguards (EFS, beta) workspace on Claude Platform starts with test requests that hold no sensitive data. After sending them, watch the bucket selected under **Sealed Safety Data storage**, the setting that decides where encrypted prompts, responses and model reasoning go. Once the bucket selection takes effect, new objects arrive under `slab/` or `safeguards-data/slab/`. The test has a blind spot: when another workspace already sends data to that bucket, new objects don't show that your change took effect.